**What a malformed request produces in a Claude batch**

Put an invalid request among the product descriptions you submit to the Message Batches API, and that request yields no message and no charge. An internal server error on a request has the same consequences. When the batch has ended, the failure shows up on the request's own result, where `result.error` describes it in the standard error shape of the Claude API. The result type for this outcome is `errored`, one of four alongside `succeeded`, `canceled` and `expired`.